A harbor-weather service summarizes forecasts for fishing crews with the Claude Python SDK. It builds its own timeout and transport objects for a flaky uplink, and its test suite uses a mocking library that patches `httpx`. Both need thought before the upgrade to v1.0.

Python SDK v1.0, released August 20, 2026, moved its HTTP layer from `httpx` to `httpx2`, a maintained, API-compatible fork. Custom `http_client`, `Timeout`, and transport objects had to be built from `httpx2`, so the service changes where it imports them from. Code using the `DefaultHttpxClient` helpers needed no edits, because those helpers were unchanged.

The mocking library is a separate matter. Applications relying on tracing or mocking libraries that patch `httpx` had to make one call at startup:

```python
import httpx2

httpx2.alias_httpx()
```

The upgrade also required Python 3.10 or later.